**Seeing whether new tunnel pods have replaced the old ones**

A sync, upgrade or apply has just gone out to a Claude Enterprise MCP tunnel on Kubernetes, and the operator wants to know how far it has gotten. Whether Argo CD, Helm or `kubectl apply` made the deploy, the check is the same. First follow the rollout's progress with `kubectl -n mcp-tunnel rollout status deployment/mcp-tunnel`. Then list the pods with `kubectl -n mcp-tunnel get pods -l app.kubernetes.io/component=gateway`. Both commands assume the default install name, `mcp-tunnel`; put in the install's own name if it has another.